Status 400 on the Admin API's `POST /v1/organizations/invites` has several possible meanings for a Claude Enterprise organization. The email address may already have a pending invite, or it may already belong to a member; in both cases the error names the existing resource. The plan may also draw members from a finite seat pool that has no free seat, a situation fixed by adding seats in the organization's plan management and retrying.